After finishing a long bug hunt, Mei runs `/compact` out of habit before starting an unrelated feature in Claude Code. She assumes that shrinking the conversation is free, then sees her usage tick up.

The `/compact` command summarizes the conversation, and it has to read the conversation it summarizes. Compacting a large context is itself a large request. That cost buys continuity, which Mei doesn't need for unrelated work. When a fresh start is wanted, `/clear` costs nothing.

In the terminal she can keep a way back to the old work. Running `/clear <name>` names the session she is leaving, and `/resume` returns to it. When she does want continuity, custom instructions tell Claude what to preserve:

```text
/compact Focus on code samples and API usage
```